**What happens when an MCP working group finishes or goes quiet**

A Model Context Protocol (MCP) working group might finish every deliverable it planned. It might instead go a sustained period without any active work. Either situation has the same outcome: the group is retired. This fits the intended lifespan of a working group, which exists to build a concrete solution and runs until its deliverables are complete.